**Briefing: the myiDecide Builder plugin for Claude**

myiDecide Builder is a plugin listed in the Claude marketplace and made by iDecide Interactive. Its purpose, according to its marketplace listing, is to build and edit interactive myiDecide presentations directly in the myiDecide Builder. The plugin shares its name with that tool, which is found at my.idecide.com.

**Scope.** The listing names five parts of a presentation that the plugin covers:

1. script
2. bespoke slide design
3. stock video
4. narration
5. menu wiring

**Contents.** Under "What's included", the listing shows a skill called `idecide-presentation-builder`. This skill builds or edits interactive myiDecide presentations, and it does that work directly in the myiDecide Builder at my.idecide.com. It runs what the listing calls "the full intake". As part of that intake, the skill asks whether the user is building a new presentation or editing one, and it creates the new presentation.

**Developer tier.** The plugin's developer tier is Verified. The Claude marketplace defines the label this way: "Verified plugins come from developers whose identity Anthropic has verified." In the case of myiDecide Builder, the developer is iDecide Interactive, so the label means that Anthropic has verified that developer's identity.

**Where it is listed.** The marketplace page is at claude.com/marketplace/plugins/myidecide-builder, and it carries an "Add to Claude" link.